# Questions and Answers: Interpreting a Network Status Event

*For developers handling `onUserNetworkStatusChanged` in the Zoom Meeting SDK for Windows.*

**What does one event contain?**
Four arguments arrive with each call:

```cpp
void onUserNetworkStatusChanged(
    MeetingComponentType type,    // What type: audio, video, or share
    ConnectionQuality level,       // Quality level
    unsigned int userId,           // Which user
    bool uplink                    // true=sending, false=receiving
) override
```

An event with `type` equal to `MeetingComponentType_VIDEO` and `uplink` set to false therefore describes the video that the user in `userId` is receiving.

**Which media can `type` name?**
Audio, video and screen share appear as `MeetingComponentType_AUDIO`, `MeetingComponentType_VIDEO` and `MeetingComponentType_SHARE`. The enum's fourth value, declared first, is `MeetingComponentType_Def = 0`, which stands for default or unknown.

**Which grades can `level` hold?**
There are seven, declared in this sequence: `Conn_Quality_Unknown`, `Conn_Quality_Very_Bad`, `Conn_Quality_Bad`, `Conn_Quality_Not_Good`, `Conn_Quality_Normal`, `Conn_Quality_Good` and `Conn_Quality_Excellent`. The SDK's quality methods all return this same `ConnectionQuality` type.

**What counts as poor?**
The service quality example in the Zoom plugin of Anthropic's knowledge-work-plugins repository draws the line inside the callback with a comparison, where `typeStr` is a text label for the medium:

```cpp
if (level <= Conn_Quality_Bad) {
    std::cout << "[WARNING] Poor " << typeStr << " quality detected!" << std::endl;
}
```

**Which levels trigger that warning?**
The comparison depends on declaration order. It is true for `Conn_Quality_Bad` and `Conn_Quality_Very_Bad`, and also for `Conn_Quality_Unknown`, which comes first in the enum. `Conn_Quality_Not_Good` and the three better grades produce no warning.